**Secret cleanup for the Managed Agents 0.20.0 upgrade**

Secret cleanup has two parts when upgrading self-hosted Claude Managed Agents to 0.20.0. First, earlier releases could expose secrets, so check which ones need to be replaced. Second, delete any vaults or credentials that were archived before 0.20.0, because their secrets can stay in the database or secret manager. The deletion can happen either before or after the upgrade.